A platform engineer at a logistics company had been asked whether the team's nightly jobs could call Claude without a long-lived secret sitting in their configuration. Before proposing any change, she wanted to know whether Anthropic offered a released way to do this, and since when.

Anthropic announced on June 17, 2026, that Workload Identity Federation (WIF) was generally available on the Claude Platform. WIF replaces static API keys with short-lived, scoped credentials issued at request time, and a workload authenticates with an identity it already has, such as an AWS IAM role or a GitHub Actions token. For her proposal, she could cite that general availability date and point the team to the Claude Console, where a first workload can be connected.